`first.content` holds the whole first response, thinking blocks included, in the Python pattern for a multi-turn Claude Messages API conversation with thinking. Appending it to `messages` as an assistant turn carries Claude's reasoning forward. The next user message follows, and the second call repeats the same `thinking` setting. This example runs on Claude Opus 5.6:

```python
client = anthropic.Anthropic()

messages = [{"role": "user", "content": "What is $120 at 25% off, plus 8% tax?"}]

first = client.messages.create(
    model="claude-opus-5-6",
    max_tokens=16000,
    thinking={"type": "adaptive"},
    messages=messages,
)

messages.append({"role": "assistant", "content": first.content})
messages.append({"role": "user", "content": "And with a $15 coupon?"})

second = client.messages.create(
    model="claude-opus-5-6",
    max_tokens=16000,
    thinking={"type": "adaptive"},
    messages=messages,
)
```